**Q: What will I see on screen while the Prior Authorization Review skill is calling its data sources?**

The Intake & Assessment subskill of the Prior Authorization Review skill (anthropics/healthcare repository) tells Claude to report on each call. Before every MCP or WebFetch call, Claude should tell you which connector it is using and what data it is querying. Once the results arrive, it should display a brief summary of the findings. Each MCP connector invocation also gets a success notification. For the NPI connector, which verifies providers, the notification reads:

```
✅👨‍⚕️ NPI MCP Connector invoked successfully
```

Forgetting to display these success notifications is one of the common mistakes that the subskill tells Claude to avoid.